The server for a subtitle-timing agent is up, and the sandboxes are not installed yet. The streaming team behind it proposes opening the network fully for now and restricting it to two hosts once editors have work in progress.

That order loses work. In self-hosted Claude Managed Agents on Kubernetes, changing `egress.mode` in `cma-values.yaml` to or from `closed` or `gateway` makes existing sandbox pods stop working. Replacing them deletes their `/workspace` files, and the editors' half-timed subtitles would go with them. The mode should be settled before any real session runs.

The team already knows its two hosts, so it can begin in `gateway` mode, where sandboxes reach listed hosts through the egress gateway. The steps for turning on the gateway end in a `helm` command that uses `upgrade`. With no sandboxes installed yet, run that last command with `install` in its place.